**Recipe: a literature survey where the expensive model does not do the bulk reading**

*Uses Claude Managed Agents (beta) and the Python SDK. Assumes `worker` is an existing `claude-haiku-5-5` agent named "Web researcher".*

*Goal.* A `claude-opus-5-6` lead plans a survey, a cheaper worker reads, and the lead checks and writes up.

*Step one: the delegation block.* A lead can delegate through subagent threads or through workflow runs, and each route has its own settings.

```python
delegation = {
    "type": "multiagent_20261001",
    "subagents": {"type": "enabled",
                  "predefined_agents": [worker.id, {"type": "self"}],
                  "inline_agents": {"type": "disabled"}},
    "workflows": {"type": "enabled",
                  "predefined_agents": [worker.id],
                  "inline_agents": {"type": "disabled"}},
}
```

Pass this as `multiagent=delegation` when calling `client.beta.agents.create` for the lead. Two details work together: `worker.id` appears in both `predefined_agents` lists, and `inline_agents` is disabled in both blocks. The aim is that reading lands on the low-cost worker on either route. `{"type": "self"}`, a copy of the lead, appears only under `subagents`.

*Step two: say what to hand off.* In the lead's `system` prompt, call the worker by its `name`, "Web researcher", and instruct the lead to send it every independent question that is heavy on reading. Ask for one self-contained task per spawn and for several spawns running in parallel. In a survey, one task might be "find and summarize studies on method A" and another the same for method B.

*Step three: say what to hold back.* Tell the lead that verification and the final synthesis are its own work. Restrict copies of itself to a sub-analysis that needs its full capability, since a copy runs on the same model as the lead.

*Step four: describe the lead.* A fitting `description` is "Plans and synthesizes research. A copy can be spawned to own one large sub-analysis."